**Exercises: paper arithmetic before a cost-cutting eval round on a Claude app**

These problems concern an eval hill-climb, in which a Claude-powered app is changed and re-scored on a fixed eval each round. All quantities are hypothetical.

**1.** The goal is lower cost. A proposed system-prompt instruction is 300 input tokens long, each case makes 12 requests, and the predicted saving is 2,000 input tokens per case at the same per-token price. Should it get a round?

*Answer.* No. The instruction's price is its per-request input tokens times requests per case: 300 × 12 = 3,600 tokens. That exceeds the predicted saving, so the candidate is disqualified without running anything.

**2.** The eval is model-graded and has never been run. How is the cost of one pass found?

*Answer.* Do a small sample run, since no results file exists, and sum the `usage` fields across its cases. Include the judge calls. A recent results file would serve in place of the sample if there were one.

**3.** The app runs on Vertex, and part of its input is served as cached reads. Which prices convert tokens to dollars?

*Answer.* Vertex's per-token prices, which have to be asked for or looked up, because first-party prices apply only to first-party traffic. Cached reads are priced below base input tokens.

**4.** A spending ceiling was approved. The data split is then settled and the projected total rises above the ceiling. What comes next?

*Answer.* Tell the person who approved it before continuing. The number of rounds, the reps and the case count that were presented have to be what really runs.